**Can I assume everything I learned on Anthropic's hosted Managed Agents works identically once we run the server ourselves?**

Most of it carries over, but not all. The hosted service (Claude Managed Agents as Anthropic runs it) and your server (the service as you run it, with its own database) have the same API. The SDK and the `ant` CLI therefore work against your server, and the general Managed Agents documentation applies to both.

The gap is features: some exist only on the hosted service. List what your agents depend on and compare it with the published differences from the hosted service, which cover the main exceptions. Do that check before deciding to self-host.